Four items have to be verified before a prior authorization review counts as finished: the output files were generated successfully, every required field is populated, the decision carries a clear documented rationale, and all required waypoint files (the subskills' saved JSON results in the `waypoints/` folder) exist. This checklist is the Quality Checks list of the prior-auth-review-skill, part of Anthropic's anthropics/healthcare repository.